**Where a scheduled task runs decides whether it is allowed**

The location of a scheduled task settles its status in a Claude Enterprise organization that has applied the HIPAA configuration, the setting that extends Anthropic's Business Associate Agreement (BAA) to local Claude Code and Cowork sessions. A task that would run in the cloud cannot be used. A task that runs on the member's own computer can be used and is covered by the BAA, including for protected health information (PHI). The covered kind is the scheduled task in Cowork or in the Code tab of Claude Desktop.